A ferry operator's timetable assistant has a leaner Claude API setup that held its pass rate in testing, and the developer wants to point all passengers at it tonight. The eval settles whether each change is kept or reverted, and that decision is made locally. Cutover needs further stages.

The first is a shadow-run: the winning configuration processes live traffic alongside the current one before it takes over. Production spend roughly doubles for as long as the shadow-run lasts, so it needs an approval of its own, separate from the budget that covered the eval runs. Cutover follows. The eval is not retired at that point; it keeps running against the new configuration, and the savings are then confirmed in the usage and cost reports wherever the assistant's traffic is attributable.